Oleg's agent resets test machines between runs, and he allowed the whole `Bash` tool so that it can delete freely. Most deletions go through, but a command aimed at the home directory did not run automatically.

The Claude Agent SDK makes an exception for critical-path removals: `rm` or `rmdir` commands whose target Claude Code recognizes as a critical path, such as `rm -rf ~`. No allow rule approves them, including a bare entry like this Python one:

```python
allowed_tools=["Bash"]
```

The permission mode determines whether such a removal is asked about or denied. When one does reach the `canUseTool` callback, Oleg's code must allow or deny it there. A hook is no shortcut, because a `PreToolUse` hook that returns `allow` can't approve a recognized critical-path removal either.